Cloud runs of a Cowork scheduled task are listed by the Compliance API (Claude Enterprise only) as remote sessions with `product_surface` `cowork_remote`. Each run happens in a session whose owner matches the task's owner. If a user created the task in Cowork, `user` identifies that person, and both `agent_id` and `started_by_user` are `null`. Passing that person's ID in `user_ids[]` on `GET /v1/compliance/apps/sessions/remote` matches these sessions.